**`tools.agent_toolset_20260401.default_config.permission_policy`**

This optional attribute is the default permission policy for tools in the `agent_toolset_20260401` toolset. It belongs to `anthropic_beta_bedrock_agent`, the Anthropic Terraform provider's resource for a Managed Agents agent on Amazon Bedrock. The policy controls whether tool calls are auto-approved or require confirmation. Its nested attributes, each optional, are `always_allow`, `always_ask` and `auto`.

```terraform
tools = [{
  agent_toolset_20260401 = {
    default_config = {
      permission_policy = { always_ask = {} }
    }
  }
}]
```